# Runbook: before leaving a Rust Managed Agents run with no operator

Use this checklist when a Claude Managed Agents (beta) session, driven by the Anthropic Rust SDK, will run while nobody is looking at it, for example a scheduled dependency cleanup.

**1. Set the spending cap at creation.** Chain `.budget(BetaManagedAgentsBudget::limit(cap))` onto the `SessionCreateParams` after `.build()`. The `cap` is a `BetaMonetaryAmount` counted in cents. A session created without a budget can't receive one afterward.

```rust
let cap = BetaMonetaryAmount::builder().amount("500").currency(BetaCurrency::Usd).build(); // $5
```

**2. Check that both application functions exist.** The loop that streams session events over SSE (server-sent events) calls two functions that you write: `approve` and `run_custom_tool`. Both receive the tool's name and its input, the latter as a `serde_json::Value`. Add that crate with `cargo add serde_json`.

**3. Make `approve` deny.** Under the `auto` permission policy, a tool call can pause until your code confirms it, and `approve` supplies the answer. It normally asks a person or applies a rule of your own. With no one watching the run, the answer is to deny. A version that allows every paused call is never acceptable.

```rust
fn approve(_name: &str, _input: &serde_json::Value) -> bool {
    false // nobody is watching this run
}
```

**4. Log the trace link.** Whoever reviews the run later needs its address:

```rust
println!("Trace: https://platform.claude.com/workspaces/default/agents/sessions/{}", session.id);
```

If the job's API key is outside the Default workspace, replace `default` in that URL with the ID of the key's workspace.